The overdue threshold in the business-pulse skill, part of Anthropic's Small Business plugin, governs how late invoices appear in the pulse, the skill's status report. Any single invoice that is more than 30 days past due gets named explicitly. Adding it to a count is not enough. The rule sits under Cash & Finance in the skill's `thresholds.md` file.